Finding a concert, show, festival or immersive experience usually begins with a place, a day or a search term. One Claude marketplace plugin accepts each of those starting points: its listing states that events can be searched by city, date, location, or keyword, across those event categories and others. That plugin is Fever Event Discovery, which explores live entertainment through Fever.